**How does Claude go about answering when I run `/brief topic` with a legal question?**

The topic brief mode, invoked as `/brief topic [query]`, belongs to the `/brief` skill in the legal plugin of Anthropic's anthropics/knowledge-work-plugins repository. Its workflow has three steps. Claude accepts your query, searches the connected sources, and synthesizes the findings into a structured brief.

Four source types are searched. Documents supply internal memos, prior analyses, playbooks and precedent. Email supplies prior communications on the topic, and chat supplies team discussions about it. The CLM (contract lifecycle management system) supplies related contracts or clauses. The result reflects only what those connected sources hold and does not substitute for formal legal research.